The fallback model is the less capable model that re-runs a request after a safety check flags it on Claude Opus 5.6, Opus 5.5, or Opus 5. It has safety systems of its own, so a fallback does not guarantee an answer: the request can be blocked there as well. When that second block happens, the user can edit the message and retry.